**Q: Which key and scope for `validate_archive`? Mine has `read:org_audit`.**

That scope isn't enough. Validate Plugin Marketplace Archive (`POST /v1/organizations/plugin_marketplaces/validate_archive`), the Claude Plugins API call that checks whether a zipped plugin marketplace would synchronize into claude.ai, takes an Admin API key holding one of two scopes: `read:plugins` or `write:plugins`. Either one is sufficient, so a key with only `read:plugins` can run validations even though the method is `POST`.

Neither `read:org_audit` nor `read:compliance_org_data` opens this endpoint. Use a key that has one of the two plugin scopes, and remember that the Plugins API is available to Claude Enterprise organizations only.